# Two migrations in sequence: cleaning up a plugin's MCP credentials

The plugin-dev toolkit's authentication reference for Model Context Protocol (MCP) servers describes two upgrades for a Claude Code plugin, laid out here stage by stage.

## From a hardcoded token to an environment variable

- **Start:** the header reads `"Authorization": "Bearer sk-hardcoded-token"`.
- **Step 1:** add the environment variable to the plugin README.
- **Step 2:** update the configuration to the `${VAR}` form, giving `"Authorization": "Bearer ${API_TOKEN}"`.
- **Step 3:** test with the variable set.
- **Step 4:** remove the hardcoded value.
- **Step 5:** commit the changes.

If the test in step 3 returns 401 Unauthorized, the reference's checks are whether the token is set correctly, whether it has expired, whether it holds the required permissions and whether the header is formatted correctly.

## From Basic Auth to OAuth

- **Before:** the entry sends encoded credentials.

```json
{
  "headers": {
    "Authorization": "Basic ${BASE64_CREDENTIALS}"
  }
}
```

- **After:** the header is gone, and only `"type": "sse"` and `"url": "https://mcp.example.com/sse"` remain.

According to the reference, the result is better security, automatic token refresh and scoped permissions, with no credentials left to manage.

## Where both paths lead

Each migration moves a plugin toward the reference's seven practices for developers. The first two are to prefer OAuth when the service supports it and to use environment variables for tokens. The others are documenting all required variables in the README, providing setup instructions with examples, never committing credentials, using HTTPS/WSS only and testing authentication thoroughly.